Installers using a solar-panel sizing helper never see errors, yet the developer suspects Claude sometimes loses its earlier calculations after long chats are condensed. The app uses Claude API compaction (beta) on Claude Fable 5.1 with `prefix_mismatch_behavior` set to `"drop_block"`, which needs the `thinking-binding-controls-2026-08-01` header beside `compact-2026-09-04`.

In that mode, a thinking block that no longer matches the conversation that produced it is discarded and the request succeeds. The loss is still recorded. The response's `input_transformations` array holds an entry for each dropped block, with `reason: "prefix_binding_mismatch"`.

The developer should read each entry's `path`. When it falls inside a kept turn, meaning one that follows the compaction block, a condition for kept thinking was broken for that turn. Examples include editing the kept message or changing `system` or `tools`.